Every request from Rosa's team goes through a company proxy gateway, and Claude Code has started failing there. Some requests come back with an `Unexpected value(s)` error for the `anthropic-beta` header, and others with `Extra inputs are not permitted`.

Those two gateway errors are the case for `CLAUDE_CODE_DISABLE_EXPERIMENTAL_BETAS`. With the value `1`, Claude Code strips pre-release `anthropic-beta` request headers from its API requests, along with the body fields that pair with them and beta tool-schema fields such as `defer_loading` and `eager_input_streaming`.

As the platform administrator, Rosa adds it to a settings file:

```json
{
  "env": {
    "CLAUDE_CODE_DISABLE_EXPERIMENTAL_BETAS": "1"
  }
}
```

There is a cost to tell the team about: what the variable removes includes MCP tool search.